The streaming parser in a live sports-commentary app has a fixed list of event types and throws an exception on anything else. Its author reasons that because she always sends the same `anthropic-version` header to the Claude API, responses can never contain anything new.

That assumption is too strong. A Claude API version preserves existing input and output parameters, yet Anthropic may make four kinds of change inside one version:

* Add optional inputs.
* Add values to the output.
* Change the conditions under which specific error types occur.
* Add variants to enum-like output values, meaning fields drawn from a set of named options, such as streaming event types.

Her parser therefore needs a default branch that skips event types it does not recognize. It should also accept responses with extra values, and her error handling should not assume that the triggers for each error type are frozen.